# Network hosts for extending Claude Desktop on 3P

Claude Desktop on third-party (3P) gains tools through desktop extensions, MCP servers, and built-in web search. Each of these brings its own hosts, and the perimeter firewall, which controls what the device can reach, must allow them only for the features in use.

Python-based desktop extensions have a fixed set. When they are enabled, devices need `github.com`, `objects.githubusercontent.com`, `release-assets.githubusercontent.com`, `pypi.org`, and `files.pythonhosted.org`. The set also includes `downloads.claude.ai` unless `disableAutoUpdates` is `true`.

Managed MCP servers depend on the configuration instead. For every entry in `managedMcpServers`, the firewall must pass the host of the server URL. An entry can add `oauth.authorizationServer` and `login.microsoftonline.com` where these are configured, and Google's Gmail server adds `gmail.googleapis.com`.

MCP Apps widgets need a wildcard rule. Each widget loads in a sandboxed iframe whose address is a generated subdomain of `claudemcpcontent.com`, different for every widget, so the entry to allow is `*.claudemcpcontent.com`. The iframes load fonts from `assets.claude.ai`. Both hosts belong to the non-essential services and are needed while `disableNonessentialServices` is `false`.

Built-in web search runs through a built-in `websearch` server, and the host to allow is that of its search provider: `api.search.brave.com`, `api.tavily.com`, `api.exa.ai`, or the host in a configured `customUrl`. Image search with Brave takes a second host, `imgs.search.brave.com`.

The named hosts above use HTTPS on port 443 and are allowed by hostname (SNI). A URL that an administrator configures can name another port, and the allowlist exported from the in-app **Egress** section shows such an entry as `host:port`.